**Setting `default_jwt_svid_ttl` in SPIRE Server**

`default_jwt_svid_ttl` controls the lifetime that SPIRE Server gives a JWT-SVID (a workload's signed JWT) unless a registration entry overrides it. SPIRE's built-in default is 5 minutes:

```text
server {
    default_jwt_svid_ttl = "5m"
    # ...
}
```

When the tokens are used for Workload Identity Federation with the Claude API, the value has a ceiling: the maximum token lifetime configured on the federation issuer, 1 hour by default. Any override on a registration entry is subject to the same ceiling.